**Q: I asked Claude how my background subagent was doing and all I got was "still running." How do the results actually come back?**

That reply is expected in Claude Code. A background subagent's results reach Claude as a completion notification, which arrives in a later turn. Claude waits for that notification before it reports what the subagent found, so a progress question asked earlier gets the answer that the subagent is still running.

If you need the result before anything else happens, have Claude wait for the subagent. In `claude -p` and the Agent SDK you can simply ask. In an interactive terminal, VS Code, or a desktop app session on your machine, first turn fork mode off by setting `CLAUDE_CODE_FORK_SUBAGENT` to `0`.